A nightly script written by Elena, a release engineer, calls `claude -p` to summarize a vendor's release notes page. The same request works when she types it into an interactive Claude Code terminal session, but the script's fetch is denied.

The two runs start in different permission modes. Terminal and VS Code sessions start in auto mode by default, where a classifier reviews fetches. Runs through `claude -p` or the Agent SDK start in Manual mode, and a call that needs approval is denied. That includes a call to WebFetch, the tool Claude uses to look something up on a web page.

Elena can start the run in auto mode, or approve the domain ahead of time with a WebFetch allow rule in a settings file:

```json
{
  "permissions": {
    "allow": ["WebFetch(domain:example.com)"]
  }
}
```

The same two fixes apply to an agent built on the Agent SDK.